**Q: Entra returns `AADSTS7000218` and says the request body must contain client_assertion or client_secret. Should I create a secret for Claude Desktop's local Microsoft 365 connector?**

The fix is a setting on the app registration, not a secret. The local Microsoft 365 connector in Claude Desktop on 3P uses a public client app, and this error means **Allow public client flows** is set to No on that local-mode app registration. With the setting off, Entra classifies token requests made through the OS identity broker as confidential, which is why the message asks for a secret or assertion.

Open the local-mode app registration in Entra and set **Allow public client flows** to **Yes**.